Samir manages a pool of minimal Linux machines that host Claude Code sessions on his company's own hardware. He never installed the GitHub command `gh` on them, so he was surprised to see sessions making GitHub API calls with it.

These machines are self-hosted runners, and Claude Code 2.1.326 (November 16, 2026) changed their default. Linux and macOS sessions with no `gh` got a built-in `gh api` by default. It goes via Anthropic, which adds their GitHub sign-in, if there is one. If that suits his teams, Samir can leave it alone, and sessions have `gh api` with nothing to install. If he would rather not have it, this runner option turns it off:

```bash
--use-anthropic-gh false
```

The change named Linux and macOS only, and it applied to sessions where `gh` is missing.